**Risk detection troubleshooting: alert emails that never arrived**

Risk detection troubleshooting is the guide for fixing an email that didn't arrive from a self-hosted Claude Managed Agents server. Risk detection has Claude review agent sessions every day, and it emails you when a daily check finds new high-risk sessions. With email set up, you are also notified when a check pauses an agent. Alerts depend on a mail server, which you connect once by configuring the server for email. The guide's other topic is a check that didn't run.